`anthropic.Timeout`, in version 1.0 and later of the `anthropic` Python package, is another name for `httpx2.Timeout`. Both names refer to one class, so a Claude API client can be given a timeout built through either:

```python
import anthropic
import httpx2

a = anthropic.Timeout(60.0, read=5.0, write=10.0, connect=2.0)
b = httpx2.Timeout(60.0, read=5.0, write=10.0, connect=2.0)
client = anthropic.Anthropic(timeout=a)
```

The look-alike `httpx.Timeout`, when it comes from the `httpx` package, is not interchangeable with them. The SDK rejects it, or the request fails when it runs.